The Postgres reference session store in the Claude Agent SDK for Python is example code with three production checks. First, size the `asyncpg` connection pool to at least the expected number of concurrent sessions, and don't share it with request-handler code that holds connections. Second, add a retention job (`DELETE WHERE mtime < ...`), because the table grows unbounded. Third, remember that the `jsonb` type reorders keys. That reordering is safe under the `SessionStore` contract, but entries should not be byte-compared.